A reporting script at a university's IT office uses each integration's friendly label as its dictionary key. Lately it crashes on empty labels, and two different tools overwrite one another in the output.

Both faults come from how the beta Get Connector Usage endpoint (`GET /v1/organizations/analytics/connectors`, Claude Enterprise plan, `read:analytics` scope) fills `connector_display_name`. The field is null in three cases: `connector_name` is already readable, the opaque id cannot be resolved to one of the organization's connectors, or display-name resolution is not enabled for the organization. Display names are also not unique. The fix in Python, where `response` is the parsed JSON body, keys on `connector_name` and treats the display name as a label only:

```python
rows = {row["connector_name"]: row for row in response["data"]}
for key, row in rows.items():
    label = row["connector_display_name"] or key
```

One tool may still show up twice, because the same connector's claude.ai usage can appear under a separate row with a readable `connector_name`.